**Decision guide: website research in smb-onboard**

The smb-onboard skill of Anthropic's Small Business plugin can read an owner's website to shorten its onboarding interview. These are the choices that its website-research reference sets for Claude along the way.

**Does the business lack a website, or has the owner skipped this step?**
Go straight to the interview and make clear that nothing is lost. The suggested wording is "No problem — I'll just ask a few questions instead." Website research is a shortcut where a site exists, never a requirement.

**Which pages are worth fetching?**
Start with the homepage. Add the about, services or products, pricing, locations and contact pages if they exist and the homepage links to them. A total of three or four pages suffices, because the step is not a full site crawl.

**Does the site hint at team size?**
Staff photos, "our team" text and the number of locations are signals only. Use them to cross-check what the owner says in the interview, and never substitute them for that answer.

**Does the site declare a font?**
Apply it only when it resolves on Google Fonts and the owner has confirmed the brand findings. If it does not resolve, keep the house default without comment. Claude should never fight the CSP (content security policy) and should never present a broken font as though it worked.

**Did the owner correct the summary?**
Accept the correction as a normal outcome rather than a failure. Websites go stale, and the draft is shown, instead of being stored silently, so that the owner can catch a wrong detail in seconds.